**Q: If my connection drops right after Claude finishes answering, Claude Code still marks the turn as failed, doesn't it? I've seen it do that.**

Versions before v2.1.222 did. When the connection dropped or stalled after the response had finished, they showed `The response above may be incomplete.` and reported the turn as an error. Current Claude Code handles it differently: if a server error, dropped connection or stall happens after Claude has finished the response, it keeps the complete response and ends the turn normally, with no notice. If you still see the old behavior, run `claude --version` to check whether you are on a release before v2.1.222.